Svetlana administers the agents used by an engineering team. Someone asks how tools were set up for one particular strand of a session, and she has been digging through old chat messages to reconstruct it.

Get Session Thread, a beta Claude API endpoint for Managed Agents, returns the thread together with its `agent`. In the example response, that agent includes:

```json
{
  "execution_identity": {
    "type": "service_account"
  },
  "tools": [
    {
      "configs": [],
      "default_config": {
        "enabled": true,
        "permission_policy": {
          "type": "always_ask"
        }
      },
      "type": "agent_toolset_20260401"
    }
  ]
}
```

The `tools` array holds one entry of type `agent_toolset_20260401`, with an empty `configs` list and a `default_config` that is enabled and has the permission policy `always_ask`. The `execution_identity` has type `service_account`. These are sample values, so Svetlana calls `GET /v1/sessions/{session_id}/threads/{thread_id}` and reads the same fields for her own thread.